For weeks, Mei's Claude Code cloud sessions opened almost at once. Then she added a step that fetches a private package with a stored token, and new sessions began taking longer to become ready.

The likely cause is the `with-network-secrets` prefix in her setup script. A setup script is the Bash script a cloud environment runs before Claude Code launches, and that prefix lets one of its commands use a network secret. Ordinarily the script runs the first time a session starts in the environment, Anthropic snapshots the filesystem when setup finishes within roughly five minutes, and later sessions begin from that environment cache without running the script.

Once a script contains `with-network-secrets`, it can run again in each new session instead of being skipped. Slower startup is therefore a known cost of using that command in a setup script.